`"local"` is one of three setting sources in the Claude Agent SDK, chosen through `setting_sources` (Python) or `settingSources` (TypeScript). It loads two files. `CLAUDE.local.md` is read from the working directory, `<cwd>`, and its parent directories. `.claude/settings.local.json` is read from `<cwd>/.claude/`, and it can also load from the repository's root when `<cwd>` is inside a git repository.

```python
from claude_agent_sdk import ClaudeAgentOptions

options = ClaudeAgentOptions(setting_sources=["local"])
```